Inline diffs, plan review, @-mentions, and conversation history are available inside VS Code or Cursor after adding one extension. Pressing `Cmd+Shift+X` on Mac or `Ctrl+Shift+X` on Windows/Linux opens the Extensions view, where a search for "Claude Code" finds it. Once it is installed, typing "Claude Code" in the Command Palette (`Cmd+Shift+P` or `Ctrl+Shift+P`) offers the **Open in New Tab** option to select. This is the Claude Code VS Code extension, `anthropic.claude-code`.